**Timeline-first and deploy-bias prompt lines**

The SRE agent breakout of Anthropic's `agent-sdk-workshop` suggests two system prompt changes that steer how the agent reasons about the mock checkout incident. The first, "force timeline-first", reads:

```text
Always establish a timeline before hypothesizing. What happened, in what order?
```

The second, "bias toward deploys", reads:

```text
When in doubt, suspect the most recent deploy.
```